**Claude for Excel: the user chooses the fix**

Claude for Excel does more than apply a repair when it handles a formula error. It explains the root cause, lays out the options and lets the user decide, which keeps the user in control of what changes. In the Claude Academy HR headcount planning tutorial, the choices it offered for a #REF! error (a broken cell reference) were 0, 1 or a custom value. Claude for Excel is available on all paid plans.